Before each rehearsal call, a choir director wants a roll of everyone who has joined. Sofia, a volunteer writing the Linux bot, cannot tell which object holds the participants.

In the Zoom Video SDK for Linux, participants are `IZoomVideoSDKUser` objects at Level 3 of the hierarchy. The singleton-hierarchy guide in the partner-built Zoom plugin (anthropics/knowledge-work-plugins) places them beneath the session, so the route runs from the SDK singleton (`video_sdk_obj`) through `getSessionInfo()`:

```cpp
IZoomVideoSDKUser* myself = video_sdk_obj->getSessionInfo()->getMyself();
IVideoSDKVector<IZoomVideoSDKUser*>* users = video_sdk_obj->getSessionInfo()->getAllUsers();

for (int i = 0; i < users->GetCount(); i++) {
    IZoomVideoSDKUser* user = users->GetItem(i);
    const char* name = user->getUserName();
}
```

`getMyself()` returns the current user, which here is the bot. `getAllUsers()` returns an `IVideoSDKVector<IZoomVideoSDKUser*>*`, iterated with `GetCount()` and `GetItem(i)`. That list includes the current user, so Sofia's bot appears in its own roll.